A subagent, in a Claude API application, is a separate request that takes one independent subtask, works in its own context and returns only its finding. When several run concurrently, the overall task waits for the slowest of them and not for their combined time. The approach can raise cost, because every subagent reads a context of its own. Any cost limit covers the full configuration, meaning the main agent and all its subagents counted together.